To get a contribution from a fork scanned by Claude Security in GitHub Actions, the plugin's CI guide recommends that a person with write access read the change and then open a pull request from a branch inside the repository. A discouraged alternative exists for cases where such a person trusts the submitter. It applies to every branch from another repository, not to a single one, and is switched on with the input `dangerously_scan_external_branches: true`.